Batch triage is how the use-case-triage skill of the ai-governance-legal plugin (Anthropic's claude-for-legal repository) handles several AI use cases presented at once, such as a list, a backlog or a product roadmap. Claude is instructed to run through each one and output a summary table first, with this header:

```
| # | Use case | Classification | Key condition / blocker |
```

After the table, Claude is to expand each row that isn't a clean approval, which means every conditional or not-approved entry.